Two comparisons settle whether tuning a Claude-powered app on a given eval can prove anything. First, is the measurement noise larger than the room between the baseline and the ceiling? Second, is it larger than the least gain the developer would act on? A yes to just one of them is enough: even an excellent change will not register as a real in-scope win. `/claude-api hillclimb` frames this as weighing the noise floor against the headroom and the smallest improvement worth acting on.